"Uncaught Exceptions" is a pitfall in the advanced reference of plugin-dev's hook-development skill: a Claude Code hook script crashes on unexpected input, for example by running `cat "$file_path"` on a file that may not exist. The recommended handling tests for the file first, writes a JSON message to stderr that lets work continue, and exits 0.

```bash
# BAD: Script crashes on unexpected input
file_path=$(echo "$input" | jq -r '.tool_input.file_path')
cat "$file_path"  # Fails if file doesn't exist
```

```bash
# GOOD: Handles errors gracefully
file_path=$(echo "$input" | jq -r '.tool_input.file_path')
if [ ! -f "$file_path" ]; then
  echo '{"continue": true, "systemMessage": "File not found, skipping check"}' >&2
  exit 0
fi
```